**Q: My team uses Jira and GitLab. I assumed those were the included servers in the engineering-workflow example plugin. Is that so?**

They aren't. In the `CONNECTORS.md` of the `engineering-workflow` template, from Anthropic's create-cowork-plugin skill, Jira and GitLab both appear under "Other options" rather than "Included servers". The file lists three placeholders, each standing for whatever tool the user connects in that category. For `~~project tracker`, the included server is Linear, and the other options are Asana, Jira and Monday. For `~~chat`, Slack is included and Microsoft Teams is the other option. For `~~source control`, GitHub is included, while GitLab and Bitbucket are the other options.